**`extra_presentation_tools` and `agent.memory`**

`extra_presentation_tools` and `agent.memory` are two points where a deployment connects to `ShoppingAgent`, the class in `shopping_agent_runtime` that runs the anthropics/commerce-agents shopping agent on the Messages API. `extra_presentation_tools` appends the deployment's `PresentationExtension`s to the agent's tool array. `agent.memory` is the deployment's `MemoryRuntime`, and a host application that has its own memory routes does its reads and deletes through `agent.memory.store`.